# Code review: a launch script for the MCP Inspector TUI

**Submitted script**

```bash
mcp-inspector --tui --server weather --config mcp.json
```

The author wants to open the MCP Inspector's terminal interface (the TUI) on one saved Model Context Protocol server, and expects `mcp.json` to be created on a fresh machine.

**Comment 1: remove `--server weather`.** The `--server <name>` flag belongs to the Inspector's CLI. The TUI has no such flag. It reads a catalog or config file, loads all of the servers in it, and has you choose from a list on screen.

**Comment 2: `--config` does not match the intent.** It starts a read-only session and errors when the file is absent, so a fresh machine would fail. The `--catalog` flag opens a writable catalog and seeds an empty one if the file is missing.

**Revised script**

```bash
mcp-inspector --tui --catalog mcp.json
```

**Comment 3: consider whether a file flag is needed.** Given neither flag and no ad-hoc target, the TUI falls back to the default writable catalog at `~/.mcp-inspector/mcp.json`.

**Comment 4: a single server can be named ad hoc.** An ad-hoc server is specified on the command line instead of in a file. For a stdio server, the command looks like this:

```bash
npx @modelcontextprotocol/inspector --tui node build/index.js
```

The TUI also accepts the shared server-selection flags `--server-url`, `--transport`, `--header`, `-e` and `--cwd`, along with `--protocol-era` for an ad-hoc server. Its OAuth client flags are `--client-id`, `--client-secret`, `--client-metadata-url`, `--client-config` and `--callback-url`. Note that `--server-url` is valid in the TUI even though `--server` is not.